**Managed Agents `quickstart` and `scheduled-deployment` examples (Anthropic Terraform provider)**

The Managed Agents `quickstart` example, at `examples/managed-agents/quickstart/` in anthropics/terraform-provider-anthropic, creates an environment and an agent. Its neighbor `scheduled-deployment` creates an agent that runs on a cron schedule. Both belong to the Claude Managed Agents group of examples for the Anthropic Terraform provider, and both need an API key or profile for the target workspace.